**The `wait` action in the Claude Messages API computer toolset**

`wait` is the computer toolset action in the Claude Messages API that waits for a specified length of time. Its input type, `ComputerWaitInput`, contains the numeric field `duration`. The value is expressed in seconds and may not exceed 300. A wait of five seconds has this input:

```json
{ "duration": 5 }
```